A vineyard's irrigation dashboard describes a soil-moisture function to Claude, and its developer waits for readings to appear. The reply holds only a structured request naming the function and a field. She had assumed the platform would execute her Python code.

In the Claude API's tool-use protocol, two block types move in opposite directions. Claude sends out a `tool_use` block with the tool name, a unique `id` and the structured `input`. Her program runs the function and sends back a `tool_result` block in a user message. Here `run_tool` is her own dispatcher and `response` came from `client.messages.create` with `claude-opus-5-6`:

```python
block = next(b for b in response.content if b.type == "tool_use")  # from Claude
result = run_tool(block.name, block.input)                          # her code

messages.append({"role": "assistant", "content": response.content})
messages.append({"role": "user", "content": [{                      # to Claude
    "type": "tool_result",
    "tool_use_id": block.id,
    "content": json.dumps(result),
}]})
```

She then calls the API again with the updated `messages`.